**Q: My router assumes that a forced tool call always lands on one of my business tools. Does that still hold with async tools?**

That assumption can break. When you force tool use in a Claude Messages API request with async tools, the forced choice can pick the wait tool, which is the tool Claude calls to wait on a running async call. Your router needs to handle a wait call as a valid outcome instead of rejecting it as unknown.

There is also a precondition. Forcing tool use is supported with async tools only where the model and the thinking setting allow forced tool use, so confirm that your combination of the two permits it.